Average time to completion on coding tasks drops when a Claude Fable 5.1 lead agent is free to continue while the subagents it delegated to are running. Quality, token usage, and cost stay similar. A harness (the program that drives the agent and its tools) gives up this gain if it halts the lead until every subagent is done, one after another. That forced stop-and-wait design is the mistake to avoid.